**An immediate acknowledgment, a pause, then the outcome**

A 4-minute test run doesn't have to begin with silence. In an example with `claude-opus-5-6` on the Claude API, the application acknowledges Claude's `run_tests` call at once by marking it `status: "running"` in the second request. Claude tells the user that tests are under way, then calls `wait`. No reply to `wait` is sent during the run. When it ends, a third request answers `wait` and supplies the outcome as another `run_tests` result, from which Claude names the failing test. This sequence is the async tools flow.